Screen 6, strategic value, is the last of six screens in the `/ip-legal:invention-intake` skill, part of the ip-legal plugin in Anthropic's claude-for-legal repository. It asks whether a disclosed invention aligns with the company's patent strategy as recorded in the practice profile, the configuration that the plugin's cold-start interview writes. The skill describes this as the point where the screen "becomes company-specific rather than doctrinal." Like the other five screens, it ends in a ✓ / 🟡 / 🔴 verdict with one-line reasoning.